**Do I need a proxy to see what my Go code sent?**

*The Claude API rejects a request that looks fine in my Go structs. I was going to route traffic through a debugging proxy to see the real bytes. Is there a shortcut in the Anthropic Go SDK?*

For failed calls, the error itself can print both sides of the exchange. When the API returns a non-success status, match the error as `*anthropic.Error`, then call `DumpRequest` for the serialized HTTP request and `DumpResponse` for the serialized HTTP response:

```go
var apierr *anthropic.Error
if errors.As(err, &apierr) {
	println(string(apierr.DumpRequest(true)))
	println(string(apierr.DumpResponse(true)))
}
```

Comparing the dumped request with what you meant to send shows how your params were serialized. These methods belong to `*anthropic.Error`, so they aren't available for non-API failures such as a connection error.